**I build agents that run for a long time and their context keeps filling up. I heard the Code with Claude talk on getting more out of the Claude Platform only suggested compaction for that. Is that right?**

No, compaction was one of three. The Code with Claude session "Getting more out of the Claude Platform" presented tool search, programmatic tool calling and compaction together as ways to keep context lean for long-running agents. Its description told attendees they would "learn to keep context lean for long-running agents with tool search, programmatic tool calling, and compaction," with live demos as the format. Managing context was one of the session's three stated goals, next to cutting cost and boosting intelligence.